Monitoring, probes, and load balancer health checks are the only sources that should be let through to port 8081 on a Claude Code self-hosted Agent Proxy, a feature in public beta. That port belongs to the proxy's health listener, an optional inbound path. For monitoring or probes to reach it, the proxy needs the value `:8081` in the environment variable `SELF_HOSTED_AGENT_PROXY_HEALTH_ADDR`.